The prefix `capp_` begins the identifier of a Claude Tag Bundle, a named set of access for Claude in Slack. When that Bundle is fetched through the beta Get Bundle endpoint of the Claude API, the identifier travels as a string at the end of the URL path `/v1/organizations/claude_tag/bundles/{bundle_id}`. The path parameter that carries it is named `bundle_id`.